**Q: Now that plugins are the main way to extend Claude, I assume standalone skills and MCP connectors are being dropped from the Claude directory?**

That assumption is wrong. Anthropic said on September 25, 2026 that skills and MCP connectors would stay as building blocks and that the Claude directory would continue to list them. Plugins are built from those pieces, since a plugin packages MCP connectors, Agent Skills, or both.

Anthropic also said that in the future developers would be able to turn their connector listing into a plugin. It described that conversion as a future capability and attached no date to it.